Choosing which organization webhook endpoint the Claude API should return takes a single value: the endpoint's ID, a string with a maximum length of 2048. The ID goes at the end of the URL path in the beta operation Get Organization Webhook Endpoint, as in `GET /v1/organizations/webhooks/{webhook_endpoint_id}`. The parameter that carries it is named `webhook_endpoint_id`, and the operation has no other path parameter.